# Troubleshooting Travel Spreadsheets Made in the Claude App

**Prices, weather or advisories seem out of date.**
Travel information changes constantly: prices fluctuate, attractions update their hours, and conditions vary. Check whether Web Search was on. When it is enabled, Claude gathers current information from multiple sources rather than using older training data. The difference is greatest for costs, seasonal weather, recent reviews and travel advisories. The toggle is in the chat bar and should be switched on before the task begins.

**The Web Search toggle is missing.**
The new Claude experience does not have one. There is nothing to switch on, because Claude searches the web when it helps.

**Text is cut off, a photo covers data, or cells are too cramped or too spacious.**
These are common spreadsheet issues, and a quality check written into the prompt helps Claude catch them before the file is opened. One wording is: "Make sure column widths and row heights accommodate the content, and images are properly sized as small thumbnails that don't overlap text." Adding "verify everything displays correctly" to the request serves the same purpose. Both instructions prompt Claude to review its own work, which gives better results on the first attempt.

**An expected Excel feature is absent.**
Ask for the feature by name. "Include dropdown menus for filtering" requests dropdown filters, and "add heat maps to show patterns" requests heat maps, which color cells by value so that patterns stand out. Claude can also add frozen panes, data bars, conditional formatting, clickable links, cell comments, formulas, charts and more.